**Maintenance notes for the `Gemfile` of a Ruby application that calls Claude through AWS**

Three lines of this application's dependency list relate to Claude. These notes explain what each is for and what to expect when the first one is upgraded.

```ruby
gem "anthropic"
gem "aws-sdk-core"
gem "aws-sdk-bedrockruntime"
```

**`aws-sdk-bedrockruntime`** can be removed only if no code uses `Anthropic::BedrockClient`, the class for the `InvokeModel` API on Amazon Bedrock's `bedrock-runtime` endpoint.

**`aws-sdk-core`** is required by two classes, so search for both before removing it. One is `Anthropic::BedrockMantleClient`, used with Amazon Bedrock's `bedrock-mantle` endpoint. The other is `Anthropic::AWSClient`, which comes in the main `anthropic` gem and reaches Claude Platform on AWS, available in beta. If that class is constructed without `workspace_id:`, confirm that each deployment sets the `ANTHROPIC_AWS_WORKSPACE_ID` environment variable, since those are the two ways to supply the workspace.

**`anthropic`** is the Anthropic Ruby SDK, and its version numbers follow SemVer (semantic versioning) conventions. Two points matter at upgrade time.

First, the gem treats improvements to its non-runtime type definitions, the `*.rbi` and `*.rbs` files, as non-breaking changes. They can therefore arrive without a new major version.

Second, the major version decides the Claude API version. Every request to the Claude API uses an API version, and this SDK sends requests under the one that was current when its major version was released. The way to a newer API version is an upgrade to a new major version of the gem. The first release to use API version `2026-10-21` is 2.0.0.